**Zoom webhooks: what do developers ask about most?**

Three asks come up commonly on the forums, according to the rest-api skill of the partner-built Zoom plugin in Anthropic's knowledge-work-plugins repository. The first is verification, whether by CRC or by event verification. The second is a question of evidence, phrased in the skill's checklist as "which event proves the user actually joined?" The third is how to limit events to subsets of users. These appear in the skill's troubleshooting file "Forum-Derived Top Questions (REST API)", a checklist of common forum questions for Zoom REST API integrations.